The Managed Agents MCP server quickstart (`mcp-server-typescript` in Anthropic's claude-quickstarts) has one tool set and two transports, and the user picks one transport. `src/tools.ts` registers the nine tools. `src/server.ts` wraps them in stdio, so that Claude Desktop or Claude Code spawns the server as a subprocess. `src/server-http.ts` wraps the same tools in Streamable HTTP, which claude.ai reaches over the network.